Blank placeholders litter the configuration of a Java subtitle-cleanup service for a film archive: the Claude key setting exists but holds an empty string, while the real token sits in another variable. On the Java SDK v2, `fromEnv()` used the empty value as the key, so a wrapper script deleted blank settings before launch.

The Java SDK v3 (Claude API version `2026-10-21`) makes the script unnecessary. Its `fromEnv()` treats an empty key or token as unset, whether it is in an environment variable or in the `anthropic.apiKey` and `anthropic.authToken` system properties, which count as the environment. With no credential set on the builder and an empty `ANTHROPIC_API_KEY`, lookup moves on to `ANTHROPIC_AUTH_TOKEN`.

```java
AnthropicClient client = AnthropicOkHttpClient.builder()
    .fromEnv()
    .build();
```

The archive's C# tools get comparable behavior: the C# SDK v13 counts an empty `ANTHROPIC_API_KEY` or `ANTHROPIC_AUTH_TOKEN` as unset.